`usage`, `stop_reason` and `stop_sequence` are among the fields in a Claude Messages API response:

```json
{
  "id": "msg_01XFDUDYJgAACzvnptvVoYEL",
  "type": "message",
  "role": "assistant",
  "content": [{"type": "text", "text": "Hello!"}],
  "model": "claude-opus-5-6",
  "stop_reason": "end_turn",
  "stop_sequence": null,
  "usage": {"input_tokens": 12, "output_tokens": 6}
}
```

`usage` reports token counts as `input_tokens` and `output_tokens`. In this example `stop_reason` is `"end_turn"` and `stop_sequence` is `null`. The remaining fields are `id`, `type`, `role`, `model` and `content`, which holds the reply as an array of blocks.